**Q: Tried the fixes, MCP tunnel still broken. Who do I contact, and can I paste in my raw logs?**

Contact your Anthropic account team, but review the log lines before sending them, because logs can hold sensitive data. For an MCP tunnel in Claude Enterprise, include the tunnel ID and domain, the time of the failure, the reviewed log lines, and the output of the tunnel client's `doctor` command.

On a Helm install named `mcp-tunnel`, this command runs `doctor`, with your pod's name in place of `<pod>`:

```bash
kubectl -n mcp-tunnel exec <pod> -c tunnel-client -- \
  /tunnel-client doctor --config /etc/tunnel-client/config/tunnel-client-config.yaml
```

If your install has another name, use it in place of `mcp-tunnel`.